`slack_channel_id` is an optional query parameter that turns the beta Claude Tag List Slack Channels endpoint of the Claude API into a single-channel lookup. It is sent alongside the required `slack_workspace_id`. The `data` array in the response then contains just that channel, or nothing at all when the channel is not set up. In this mode the endpoint ignores both `limit` and `page`.

```bash
curl -G https://api.anthropic.com/v1/organizations/claude_tag/slack_channels \
    -H 'anthropic-version: 2026-10-21' \
    -H 'anthropic-beta: experimental-claude-tag-2026-10-21' \
    -H "Authorization: Bearer $ANTHROPIC_API_KEY" \
    -d 'slack_workspace_id=T0123ABCD' \
    -d 'slack_channel_id=C0456EFGH'
```